`audioOption` is a field of `ZoomVideoSDKSessionContext`, the structure passed to `joinSession` in the Zoom Video SDK for Windows. The session join pattern in the partner-built Zoom plugin for Claude sets its `connect` member to false and its `mute` member to true before joining:

```cpp
context.audioOption.connect = false;  // Connect in onSessionJoin
context.audioOption.mute = true;
```

Audio is connected later, in the delegate callback that fires once the session has been joined, through the SDK object `g_sdk`:

```cpp
void onSessionJoin() override {
    g_sdk->getAudioHelper()->startAudio();
}
```